**Q: I'm new to this and trying to work out who the BWG Global Research plugin for Claude is actually meant for. Is it a general web-research helper that anyone would use to look things up?**

No, it is narrower than that. According to BWG Global Research's own listing in the Claude Marketplace, the plugin is aimed at investors, and what it opens up is BWG's proprietary primary research. BWG says the plugin gives investors direct access to that research "through the AI tools they already use and have customized." The listing also ties the plugin's functions, such as searching BWG's Library, to the user's subscription entitlements.